# Worked Example: One Query Through a Claude Re-ranking Pipeline

This example traces the query "What did the eng team do with INC-2023-Q4-011?" through the Python retrieval pipeline of the Claude Academy course "Claude with Amazon Bedrock". Re-ranking here means asking Claude to reorder search results by relevance.

**Step 1: hybrid search.** The retriever runs the query against the vector index and the BM25 index as usual.

**Step 2: merge.** The two result sets become one list. At this point the cybersecurity section might sit at the top.

**Step 3: hand-off.** The merged results go to the re-ranker, the function `reranker_fn(docs, query_text, k)`. The retriever calls it automatically after the initial hybrid search.

**Step 4: prompt.** The re-ranker sends everything to Claude with a specific prompt. Filled in with this query, the typical structure of a re-ranking prompt reads:

```
You are tasked with finding the documents most relevant to a user's question.

<user_question>
What did the eng team do with INC-2023-Q4-011?
</user_question>

Here are documents that may be relevant:
<documents>
<document>Section 10...</document>
<document>Section 2...</document>
<document>Section 7...</document>
<document>Section 6...</document>
</documents>

Return the 3 most relevant docs, in order of decreasing relevance.
```

The question sits in `<user_question>` tags, each candidate has its own `<document>` tag inside `<documents>`, and the last line states the task.

**Step 5: reordered list.** Claude returns the most relevant documents in a new order. Because the question concerns the engineering team, Claude can recognize that the software engineering section deserves priority over sections that only mention the incident.